# Worked example: a refactoring session in a large monorepo with Claude Code

Priya maintains the payments service in a very large monorepo, and her task touches only two directories. She runs Claude Code 2.1.80 (March 19, 2026).

She begins by listing those two directories in the `worktree.sparsePaths` setting. Added in 2.1.76 (March 14, 2026), it makes `claude --worktree` check out only the needed directories through git sparse-checkout. She then starts a worktree session with a display name:

```bash
claude --name payments-refactor --worktree
```

The `--name <name>` flag, short form `-n`, came in 2.1.76 too. That release also limited `--plugin-dir` to one path per flag, so loading two plugin directories would mean writing the flag twice.

Before the difficult part, Priya types `/effort`, the 2.1.76 command for setting the model effort level. Because 2.1.80 improved it, she can see what auto currently resolves to. Her review skill carries an `effort` frontmatter field, supported from 2.1.80, which overrides the level whenever the skill is invoked.

To try a second approach she runs `/branch`. Version 2.1.77 (March 17, 2026) renamed `/fork` to `/branch` and kept `/fork` working as an alias. She wants the answer from two replies before the newest one, so she runs `/copy 3`; the optional index, also from 2.1.77, copies the Nth-latest assistant response.

Later she works on a follow-up in the VS Code extension and has to leave her desk. There she runs `/remote-control`, added to the extension in 2.1.79 (March 18, 2026). It bridges the session to claude.ai/code so she can continue from a browser or her phone.